Five lines in a projection should be calculated as a percentage of revenue rather than typed in as hardcoded numbers: cost of goods sold, sales and marketing, general and administrative, research and development, and stock-based compensation. Every projection year should use consistent formulas, and no cell should show #REF!, #DIV/0! or #VALUE!. Anthropic's 3-statement-model skill, in the model-builder agent plugin, calls this group of tests formula integrity and numbers it check category 8.